**`<plugin> runs without its hooks on <host>` (Claude Desktop)**

The message `<plugin> runs without its hooks on <host>` appears in Claude Desktop with your plugin's name and the SSH remote machine's name filled in. It relates to Desktop omitting a plugin's hooks when copying the plugin to the remote machine, which keeps those hooks from running in SSH sessions. When the message comes with a step to take, follow the step, then start a new session. If the hook blocks actions and your organization relies on it, ask your administrator to define it on the remote machine.